Code Modernization (`code-modernization`) is a Claude Code plugin listed in Anthropic's `claude-plugins-official` marketplace. A user points it at a legacy codebase and gets four things back: an understanding of what the code is and what it does, a plan that the user approves, the modernized code itself, and proof that the new code behaves like the old code.